**Intune Company Portal and macOS device requirements**

Intune Company Portal provides the identity broker that Claude Desktop on 3P uses for Microsoft Entra ID sign-in on macOS. Each device needs:

- Intune Company Portal installed.
- An Extensible SSO configuration profile of type Redirect, pointed at the Microsoft Enterprise SSO plug-in and deployed through the MDM (mobile device management) system.
- Enrollment in an MDM and registration in Entra ID.

Without the Extensible SSO profile, the broker is unavailable.